Before a company can adopt AI sustainably and measure its impact, Anthropic argues, it needs organizational groundwork in place. That means an AI strategy, alignment within the organization, and a clear framework for AI governance. Anthropic collected these best practices from its own work alongside leaders setting the course for AI in their organizations, and it presents them as Step 1 of its Enterprise AI Transformation Guide, under the title "Lay the foundation."